**Q: I'm new to writing MCP servers. My build tool takes minutes. What do I send back so Claude Code knows the job is still going?**

Answer the `tools/call` with a task, provided the request carries the MCP tasks extension (`io.modelcontextprotocol/tasks`). The task object itself is the JSON-RPC `result` of your response, and it needs no `content` array:

```json
{
  "resultType": "task",
  "taskId": "build-7f3a9c2e",
  "status": "working",
  "statusMessage": "Compiling, 40 of 212 files done",
  "createdAt": "2026-10-22T14:03:07Z",
  "lastUpdatedAt": "2026-10-22T14:03:07Z",
  "ttlMs": null,
  "pollIntervalMs": 10000
}
```

The line people forget is `"resultType": "task"`. That value marks the reply as a task; leave it out and Claude Code reads your reply as a plain result. `statusMessage` and `pollIntervalMs` are optional in this object.